**Which control makes Claude Sonnet 5 faster and cheaper?**

Lower cost and quicker replies are available from Claude Sonnet 5 to developers willing to accept some loss of capability. The Claude API control for that exchange is the effort parameter. Its default is `high` on both Claude Sonnet 5 and Claude Sonnet 4.6. Two levels sit beneath the default, `medium` and `low`, and two sit above it, `xhigh` and `max`. Testing a workload at several of them is the way to adjust how many tokens it uses relative to the intelligence it gets.